For an application in which response time is critical, a fast and cost-efficient model serves better than one tuned for the greatest possible intelligence. Of the three Claude model families, the quickest one, designed for exactly that priority, is Claude Haiku. A team that selects it gains speed and cost efficiency and accepts that peak intelligence is not what the family is optimized for.